Linear's listing in the Claude Marketplace names "Keep everyone informed" as one of the things teams can do with the product. By the listing's account, Linear, a product development system powered by Claude, can summarize progress, surface blockers, and draft project updates. The stated purpose is to let teammates see what needs attention.